Protected Resource Metadata discovery in the Model Context Protocol (MCP) is how a client finds the RFC 9728 document that gives the location of a server's authorization servers. The 2026-07-28 specification defines two mechanisms, and an MCP server MUST implement one of them. With the first, the server includes the resource metadata URL under `resource_metadata` in the `WWW-Authenticate` HTTP header of its `401 Unauthorized` responses, as RFC 9728 Section 5.1 describes. With the second, the server serves the metadata at a well-known URI as specified in RFC 9728.